`documents-reader-cli.md` is the CLI-transport version of the reader agent used by Contract Reasoning in Anthropic's experimental Claude for Healthcare plugin. Its role matches that of `documents-reader-mcp.md`: reading contracts that the direct sweep couldn't finish. The difference is in its tools, as it uses Bash instead of MCP tools and has no ToolSearch. The skill's Security notes call it the weaker path and advise preferring the MCP path when it is available.